`values.yaml` shouldn't be the only thing you keep from a Claude Enterprise MCP tunnel deployment on Kubernetes. Beside it, record the chart version and the chart digest, the two values that fill `<chart-version>@<chart-digest>` in the chart's `oci://` reference. Write them down once the chart is deployed, because each later change to the install needs them.